**Q: Sizing our setup here. We have ten customers on a promptable Claude offering, all eligible for EFS, and one of them serves Claude to its own customers. What's the user profile count?**

Eleven. Under Enterprise Frontier Safeguards (EFS), a promptable offering uses a single user profile for each end customer, which is the term for a customer of yours. The exception is an end customer that serves Claude to its own customers, which gets two user profiles.

In your case, nine end customers take one profile each and the tenth takes two. Pooling them isn't an option, because a promptable offering's traffic shouldn't be sent under a shared user profile.